# Decision guide: where a Claude Code mod should show information

A Claude Code mod is a plugin whose hooks can draw in the interface. Each place it can draw has a limit that affects the choice.

**For a brief notice, use `$.ui.toast`.** The toast stays for 4 seconds unless you pass `{ timeoutMs }`. Don't count on a series of toasts all being seen in the classic renderer, where a mod's newer toast can replace its older one, whether that one is showing or still waiting.

**For entries in the conversation, use `$.ui.place`.** One mod can hold 500 placed rows in a conversation at a time. Once it's full, a call with a new `id` resolves to `{ isPlaced: false, reason: 'a plugin holds at most 500 placed rows' }`.

**For context beside a question, draw above the question dialog and keep it short.** All mods share the space: 12 rows in the terminal and 48 in the Desktop app or the VS Code extension, measured at a 40-column width. Over the limit, the dialog appears without your elements.

**For a pane, consider terminal width.** A pane opened without the user asking is placed from 144 terminal columns. After the user has opened it once, 110 columns are enough.

**For content that changes often, plan around throttling.** Redraws from `$.ui.invalidate('ui.render')` run at 10 a second. In the terminal, the visible pane, the expanded band, and the hint line under the prompt get 30 a second. Calls that arrive sooner are coalesced. Clicks delivered through `ui.pointer` are held to two a second, and the app drops the others.